Support staff for an escape room design tool get an occasional ticket saying that Claude would not help with a puzzle idea. The Java backend records only that the reply ended early, so staff cannot tell the customer anything useful.

The Claude API describes a refusal in structured form. In the Java SDK, when `stopReason()` equals `Optional.of(StopReason.REFUSAL)`, the response includes `stopDetails()`, which offers a `category()` and an `explanation()`. Three things need unwrapping with `.ifPresent(...)`: the details object and each of its two fields.

```java
if (response.stopReason().equals(Optional.of(StopReason.REFUSAL))) {
    response.stopDetails().ifPresent(details -> {
        details.category().ifPresent(c -> System.out.println("Category: " + c));
        details.explanation().ifPresent(x -> System.out.println("Explanation: " + x));
    });
}
```

The comparison is against an `Optional`, not a bare `StopReason.REFUSAL`. Writing both values to the ticket gives staff the reported category and explanation whenever they are present.